**Q: Our export headers are pretty obvious. Why does Claude for Manufacturing onboarding make me confirm every single file?**

The `onboarding` skill requires it however clear the headers look. Claude is told to infer what each export file is from its headers, then have the user confirm each one, and never to accept the inference alone. The reason the skill gives is that "a file identified wrong is worse than a file not identified, because it will be joined." The plugin builds one dataset joined from the plant's systems and exports, so a misidentified file would become part of that dataset.